Upload first, reference second: that is the order for giving Claude a local document through the Files API. The upload produces an identifier, and the message names the document by that identifier. With Anthropic PHP SDK 0.43.0 or later and no beta header, the calls are `$client->files->upload()` and `$client->messages->create()`, and the identifier is `$file->id`:

```php
use Anthropic\Core\FileParam;

$file = $client->files->upload(
    file: FileParam::fromResource(fopen('minutes.txt', 'r'), contentType: 'text/plain'),
);

$message = $client->messages->create(
    model: 'claude-opus-5-6',
    maxTokens: 1024,
    messages: [['role' => 'user', 'content' => [
        ['type' => 'document', 'source' => ['type' => 'file', 'fileID' => $file->id]],
        ['type' => 'text', 'text' => 'List the action items.'],
    ]]],
);
```